An operations director has a few minutes before the floor walk. Overnight an export failed, one press has been down more than any other this month, a customer's parts are on quality hold, and several smaller fixes are pending. He wants to know which of these his morning report will put first.

On the short Operations page from the morning-plant-pulse skill in the Claude for Manufacturing plugin, "Today's decisions" shows three decisions at most. The order is export failure, then the machine decision for the worst asset by downtime month to date, then a customer quality hold, then anything else by what is at stake.

In his case the export failure, the press and the hold fill the three places. One line after them names the fixes still waiting and links to the full Operations page.